**What can a Bundle be attached to that makes it uneditable in the Claude Tag API?**

The beta Claude Tag API, available to Claude Enterprise organizations only, doesn't support editing a Bundle with attachments such as these:

- the organization
- an environment
- a member's account
- a project
- a member's one-to-one chat with Claude
- an Enterprise Grid as a whole

A request to change such a Bundle returns status `400` with the code `bundle_attachment_not_supported`, even when the request would change nothing. The error message introduces these items with "such as", so treat them as examples. You can still delete the Bundle's credentials with the API, and other changes are made in claude.ai.